`retry-after`, when present on a failed Claude API response, fixes the delay before the SDK's next attempt: the SDK waits as long as the header states. Responses without it get exponential backoff, meaning waits that lengthen between attempts, ranging from 0.5 to 8 seconds. An application that calls the Claude API over plain HTTP has no SDK to do this work. Its own code should honor both `retry-after` and `x-should-retry` (the `true` or `false` header on whether to retry), apply backoff, and cap the number of retries.